Anthropic's `browser-use-demo` (in the claude-quickstarts repository) is optimized for web automation and focuses exclusively on browser-based tasks. It has DOM-aware features, meaning features that work with the page's element structure, such as element targeting, page reading and form manipulation. Computer use, by contrast, provides general desktop control for any application. The browser demo shares many capabilities with the computer use demo, but adds web-specific actions and can target elements by reference instead of only by coordinates.